**Exposing a Go function as an MCP tool**

Once a handler function such as `getForecast` or `getAlerts` is written, a Go server for the Model Context Protocol (MCP) still needs to link it to a tool name and a description. Those two strings go in an `mcp.Tool` struct. The server, that struct and the handler are then passed together to `mcp.AddTool` from the MCP Go SDK, one call per tool.

```go
mcp.AddTool(server, &mcp.Tool{Name: "get_forecast", Description: "Get weather forecast for a location"}, getForecast)
mcp.AddTool(server, &mcp.Tool{Name: "get_alerts", Description: "Get weather alerts for a US state"}, getAlerts)
```